**The one marketplace that needs no source declaration**

Turning on Claude Code plugin suggestions for a marketplace normally means declaring its source in managed settings alongside its name. Anthropic's official marketplace is the exception: only the official Anthropic source is able to register under its name, so a declaration is unnecessary. The administrator allowlists the name by itself, and the whole setting is `{ "pluginSuggestionMarketplaces": ["claude-plugins-official"] }`.